**Showing a launcher's own resume command on exit**

A program that launches Claude Code may have a resume command of its own, and it may want Claude Code's exit hint to point to that command. Since version 2.1.323 this is possible. The launching program sets a variable, and the exit hint then names its resume command. That variable is `CLAUDE_CODE_RESUME_HINT_COMMAND`.